**The environment key owns the environment, so it can stop work items too, right?**

*My workers long-poll a Claude Managed Agents self-hosted environment with the `sk-ant-oat01-...` key that I generated in the Console. I planned to hand the same key to our on-call bot for queue stats and stops.*

That key is the wrong credential for the bot. Reading queue statistics (`stats`) and stopping a work item (`stop`) are control-plane calls. They authenticate with `x-api-key` and carry the `managed-agents-2026-04-01` beta header; the environment key doesn't authenticate them. Give the bot an API key, and host it away from the workers. The API key is scoped to your organization, and on a worker host the agent's tool calls could reach it.